**Errors when the server never saw a request**

An engineer at a sports media company finds failures on the Inference hooks settings page, but her AI security server's access log is empty for those times. Inference hooks send Claude Enterprise prompts to that server for allow or deny verdicts. She worries the failures will trip the circuit breaker, which stops enforcement after sustained server failures.

Two error types fit an empty log, and neither counts toward the breaker. `DlpWebhookBlockedError` (category `webhook_error`) means the endpoint URL isn't `https://` on port 443 or can't be parsed, so no request went out. Correcting the URL, for example moving off port 8443, addresses it. `DlpWebhookRelayError` (category `relay_error`) is a failure inside Anthropic's systems, where the server usually wasn't contacted.

If her organization runs shadow mode, where verdicts are returned but a deny blocks nothing, no error of any type counts toward the breaker.